`cma-server-upstream` is the Kubernetes Secret that must already contain your model gateway's key when you run `helm install` or `helm upgrade` for self-hosted Claude Managed Agents on the `gateway` provider. While the key is missing from it, a new server pod doesn't start. If the server values file sets `earlierNames: true`, the Secret goes by another name. Docker Compose installs work differently: there you pass the key's environment variable to the server.